**Where can I see what a risk detection check cost?**

*Our self-hosted Claude Managed Agents setup has risk detection reviewing agent sessions daily. My manager asked what the latest run cost. Is that shown anywhere?*

Yes, on the **Risk detection** page, where administrators see the cost of the last completed check. If you aren't an administrator, ask one to look it up for you.

Read the figure with two details in mind. It refers to the last check that completed, so a check still in progress isn't the one shown. And checks differ in scope: the first one reviews sessions from the last 28 days, while later daily checks review new and changed sessions since the last check. The cost comes from calls to Claude Haiku 5.5, which your server's inference provider bills.